For Claude for Enterprise customers using Claude Code, project instructions are billed at full input-token price on a session's opening request, then at the far cheaper cache-read rate while requests keep arriving within about five minutes of one another. Editing the instructions resets this: the cache is keyed to content, so a modified file misses it and the next request is charged in full. The feature behind this pattern is Anthropic's prompt caching, which Claude Code applies to `CLAUDE.md`.